**Q: How could a more capable Claude model ever come out cheaper? That sounds like marketing.**

The mechanism is token count. A stronger Claude model tends to spend fewer tokens on the same task, so when you run it at a lower effort setting it can beat a weaker tier on cost as well as on score. In cost searches on the Claude API, that combination is frequently the cheapest configuration. Two limits apply. The token saving is a measured direction, with no fixed magnitude you can plug into a spreadsheet. The pattern was also measured at list prices on ordinary-sized tasks and depends on the benchmark. Verify it on your app's own eval instead of assuming it holds.